Two skills, `customer-inquiry-intake` and `data-consolidate`, supply the last step of Chain 1, the chain that runs from RFQ to quote in Anthropic's Claude for Manufacturing plugin. Neither is piped through the other, since each counts as an independent input. The skill whose stated chain position is that final step is quote-build, which produces the make-to-order quote.